**Q: I assumed the Claude Science allowlist entry in the Compliance API only lists the domains that were added or removed. My diff looks way too big. What am I missing?**

The entry is not a delta. In a `claude_science_network_allowlist_changed` update, found in the `updates` array of a `ClaudeOrganizationSettingsUpdated` activity, `previous_value` and `current_value` each hold the organization's complete saved network allowlist for the standalone Claude Science desktop app. A saved list includes built-in domains and custom domains alike. Every item is a lowercase hostname, optionally prefixed with `*.`.

```json
{
  "type": "claude_science_network_allowlist_changed",
  "previous_value": ["data.example.com"],
  "current_value": ["data.example.com", "*.example.org"]
}
```

To find what changed, compare the two arrays yourself: here `*.example.org` was added. Either value can also be null, which means that no list was saved at that point.